**I've always used `input_tokens` as the prompt size for Claude API calls. Since enabling caching, my prompt-size graph fell off a cliff. Did my prompts shrink?**

They didn't. `usage.input_tokens` counts only the uncached remainder of the prompt, the part processed at full price. Tokens written to the prompt cache and tokens read from it are reported separately, so the real size is the sum of three fields. In Python:

```python
total_prompt = (
    response.usage.input_tokens
    + response.usage.cache_creation_input_tokens
    + response.usage.cache_read_input_tokens
)
```

An agent that has run for hours can show just 4K in `input_tokens` because the rest was served from cache. Plot the sum on your graph instead of the single field.